Whole, in pieces, or as a parsed object: the Anthropic Python SDK offers three ways to read a Claude API response body on demand. For the whole body, there are `.text()`, `.json()`, and `.read()`. For pieces, there are `.iter_lines()`, `.iter_bytes()`, and `.iter_text()`. For the object that the method returns, there is `.parse()`. These apply to a response opened with `.with_streaming_response`, which reads the body only when a reading method is called.

```python
with client.messages.with_streaming_response.create(
    max_tokens=1024,
    messages=[{"role": "user", "content": "What is 2 + 2?"}],
    model="claude-opus-5-6",
) as response:
    print(response.json())
```